`"type": "event"` is what the outer object of a Claude Managed Agents webhook says about itself, and it does not describe what happened. A handler therefore gains nothing by routing on it. The specific kind of event, such as `"session.status_idled"`, lives in `data.type`, and that is the value to switch on. This Python excerpt takes `event` from the Anthropic SDK's `client.beta.webhooks.unwrap()`; `notify_user` and `alert_oncall` are application functions:

```python
data = event.data
match data.type:
    case "session.status_idled":
        notify_user(client.beta.sessions.retrieve(data.session_id))
    case "vault_credential.refresh_failed":
        alert_oncall(data.vault_credential_id)
```